**Isolation in Claude Duet: which machine holds what**

Anthropic's agent Claude Duet spreads its work across separate machines so that credentials stay away from the model.

The browser has its own dedicated virtual machine in the cloud, apart from the model and apart from the cloud computers the agent works on. The agent operates it only through a fixed set of commands: open this page, click here, type this. None of those commands can read cookies out of the browser. Whatever a site runs remains on the browser machine, so the site's code and cookies don't reach Claude Duet's memory or the user's connected apps.

Some material does cross back: the page's text, screenshots if used, and downloads, because the agent has to read them to do its job. For that reason Claude Duet has other checks and also uses the prompt-injection safeguards described in Anthropic's browser-use research.

The browser machine is also the only place where the single-use key for a password exists. A password typed into the Claude app's sign-in form is encrypted on the user's device with that key and travels unopened to the browser, which enters it on the site. The design goal is that the model doesn't see the password and can't save or repeat it.

Connected apps follow the Claude Managed Agents design. A sign-in token for a connected service never enters the machine where the agent works. That machine holds a placeholder, and a proxy outside it substitutes the real value only as a request is made.

Anthropic says it built a threat model of the whole system, across the repositories and trust boundaries it touches, and that each new credential feature is red-teamed on an isolated rig before it ships to anyone.